**I've been poking at the Control Chrome extension for Claude and I'm curious about the plumbing. My guess is that it takes screenshots and fakes mouse clicks. Is that how it talks to the browser?**

No, the mechanism described for it is a different one. Control Chrome, the extension in the Claude plugin marketplace, uses Chrome's AppleScript API to control Google Chrome programmatically. In the words of its marketplace description, "It uses Chrome's AppleScript API to control the browser programmatically." That scripting interface is how the extension lets Claude manage tabs, navigate, read page content and automate the browser. Its ten tools, such as list_tabs, switch_to_tab, get_page_content and execute_javascript, are named for browser operations, and the list includes no screenshot or click tool.